**Prompt caching the computer use tool definition**

*Long desktop sessions resend the same tool definition every turn. How do I cache it? Also, what happens if I mark the second of five results in one turn?*

Add `cache_control` to the toolset entry itself in the Claude API `tools` array. The parameter is entry only, and it sets a prompt caching breakpoint at the toolset definition:

```json
{
  "type": "computer_toolset_20260801",
  "cache_control": { "type": "ephemeral" }
}
```

Your second question concerns a batch action, where Claude returns several computer actions in a single turn. A breakpoint on any `tool_use` or `tool_result` block in a batch takes effect at the end of that batch. Marking the second of five results therefore takes effect after the fifth, at the batch's end.